An admin who must settle how Claude reaches tools in a Slack channel has three routes, according to Anthropic. Existing role-based access can do the work if members rely solely on connectors from their own Claude accounts. A shared toolset can be offered under an agent identity. Or the decision can be made separately for each tool. These choices came to Claude Tag with personal connectors, announced on September 24, 2026.